# Upgrade notes: what changed in Claude Code 2.1.77

Claude Code 2.1.77 was released on March 17, 2026. These notes sort four of its changes by how much they ask of someone upgrading from an earlier version.

**Action required: continuing an agent.** The Agent tool dropped its `resume` parameter. Any prompt or instruction that mentioned the parameter needed updating to the new form for continuing a previously spawned agent:

```
SendMessage({to: agentId})
```

Sending to a stopped agent had produced an error before this release. From 2.1.77, `SendMessage` auto-resumed such an agent in the background.

**Recommended: validate plugins again.** The `claude plugin validate` command became more thorough. It started checking the frontmatter (the YAML header) of skills, agents and commands, and the `hooks/hooks.json` file as well, catching YAML parse errors and schema violations.

**Optional: command names and arguments.** `/fork` was renamed `/branch`, and the old name remained as an alias. `/copy` gained an optional index, so `/copy N` copies the Nth-latest assistant response. For example, `/copy 2` takes the response before the most recent one.

**Informational: output token limits.**

| Model | Change in 2.1.77 |
|---|---|
| Claude Opus 4.6 | default maximum output increased to 64k tokens; upper bound increased to 128k tokens |
| Claude Sonnet 4.6 | upper bound increased to 128k tokens |